Two TTL (time to live) values appear when a heartbeat is recorded for a self-hosted environment work item through the Claude API: the one the caller wants and the one applied to the lease. On the beta endpoint `POST /v1/environments/{environment_id}/work/{work_id}/heartbeat` (Record Heartbeat), the effective value is reported in the response as the number `ttl_seconds`. The wanted value is stated in seconds, can be omitted, and travels in the query string as the numeric parameter `desired_ttl_seconds`.